A desktop note-taking app built in TypeScript lets each user enter their own Claude key on a settings screen. The key arrives while the app is running, so the developer needs to hand that exact value to the code that calls Claude, instead of relying on whatever is set on the machine.

The Claude API TypeScript client takes an explicit key through the `apiKey` option of its constructor:

```typescript
import Anthropic from "@anthropic-ai/sdk";

const client = new Anthropic({ apiKey: "your-api-key" });
```

In the app, the value from the settings screen replaces the placeholder string. This form is meant only for cases where a specific key must be injected. Otherwise, `new Anthropic()` with no arguments resolves credentials from `ANTHROPIC_API_KEY`, `ANTHROPIC_AUTH_TOKEN` or an `ant auth login` profile, and that default is preferred for local development.